**How to prepare the data and output file with session-report**

These are the opening steps that the session-report skill, from Anthropic's `claude-plugins-official` repository, gives Claude for building an HTML report of Claude Code usage. In the commands, `<skill-dir>` means the directory that holds the skill's `SKILL.md`.

**Run the analyzer.** The script `analyze-sessions.mjs` is bundled next to `SKILL.md` and is called with its absolute path:

```sh
node <skill-dir>/analyze-sessions.mjs --json --since 7d > /tmp/session-report.json
```

The `--since 7d` argument reflects the default window, the last 7 days. If the user passed another range, for example `24h`, `30d` or `all`, Claude uses that range instead. An all-time report is produced by leaving `--since` out.

**Read the result.** Claude opens `/tmp/session-report.json` and skims six sections: `overall`, `by_project`, `by_subagent_type`, `by_skill`, `cache_breaks` and `top_prompts`.

**Copy the template.** The file `template.html` is bundled alongside `SKILL.md` as well. It is copied into the current working directory under a name that carries the date and time:

```sh
cp <skill-dir>/template.html ./session-report-$(date +%Y%m%d-%H%M).html
```

**Check the size before embedding.** The analyzer's JSON goes into the copied page. When that JSON exceeds 2MB, Claude first cuts `top_prompts` to 100 entries and `cache_breaks` to 100. The skill notes that both lists should already be capped.

**Change the copy with Edit.** Modifications to the output file are made with the Edit tool and not with Write, so that the template's JS and CSS are preserved.